**A plugin command that relies on a skill for specialized knowledge**

To see how a Claude Code plugin command can use a plugin skill's specialized knowledge, look at an API documentation case. The user passes one API file, announced in the frontmatter by `argument-hint: [api-file]`, and the command pulls its contents in through a file reference to the first argument:

```markdown
API source code: @$1
```

The command describes itself as "Document API following plugin standards". In anthropics/claude-plugins-official, the plugin-dev plugin's command-development skill lists it in its examples file `plugin-commands.md` under the title "Skill Integration", with the file name `commands/document-api.md`.